# The life of a vault under `ant apply`

A vault in Claude Managed Agents holds credentials. `ant apply`, from Anthropic's `ant` CLI (2.18.0 or later), handles only the container, and each stage of a vault's life reflects that limit.

**Definition.** The file carries a `display_name` and optional metadata. Inside `vaults/`, location is enough to identify it. Anywhere else it must declare `type: vault`, since no filename marks a file as a vault.

```yaml
# vaults/support.yaml
display_name: Support tools
```

**Creation and renaming.** Applying the file creates the vault, and editing `display_name` and applying again renames it.

**Filling.** Credentials go in through a separate step, either `ant beta:vaults:credentials create` or an SDK. `ant apply` never reads or diffs them, so they never appear in a plan. Credentials are one of three things it doesn't manage at all; uploaded files and sessions are the other two.

**Use by a deployment.** The `vault_ids` field of a deployment accepts `vlt_...` IDs and not paths. The vault therefore has to exist first. Apply it, then read its ID from `claude-lock.json`, the file where `ant apply` records IDs under each file's path as the plan prints it:

```sh
ant apply vaults/support.yaml
jq -r '.resources["./vaults/support.yaml"].id' claude-lock.json
```

Copy the printed ID into the deployment's `vault_ids` and apply the deployment.

**Removal.** When `--prune` removes a vault, the vault is archived, and archiving purges its secrets. The repository holds no copy of them, because the file only ever described the container.